An HTTP 400 from a batch submission on the Claude API does not by itself say which problem occurred, since several specific errors share that status. After a 400 from `POST /v1/messages/batches`, which creates a Message Batch of Messages API requests, check `error.details.error_code` in the body. The endpoint-specific values paired with status 400 are `workspace_human_review_disabled`, `organization_on_hold`, `cmek_key_disabled` and `claude_code_key_creator_not_member`. General HTTP errors, which any method can return, remain possible too.